**Self-test: Enterprise Frontier Safeguards**

Enterprise Frontier Safeguards (EFS) is a beta offering that gives eligible organizations Zero Data Retention, with safety data written to storage they own. Decide whether each statement is true or false before reading the answer.

**1. An administrator can turn on Anthropic Human Review for an EFS workspace.** False. EFS keeps Anthropic Human Review off at all times. Automated safety monitoring continues to check the traffic, and that step exposes the content to no person.

**2. On Anthropic-managed storage, Anthropic staff never review monitoring findings.** False. With Anthropic Human Review on, a small, specialized team at Anthropic can review what automated safety monitoring finds. Such a workspace is not on EFS.

**3. One CloudFormation stack can connect three EFS buckets in an AWS account.** False. Connecting more than one bucket in the same account is supported, but every bucket takes a CloudFormation stack, or a Terraform folder, of its own.

**4. Two Anthropic organizations in the same AWS account can write to one EFS bucket.** False. Sharing the account is fine. Each organization still needs a separate bucket with its own KMS key, and use of a bucket ties it to a single organization.

**5. An EFS customer on Claude Models on Google Cloud (Anthropic managed) keeps both bucket and keys in Google Cloud.** True. Google Cloud Storage holds the bucket, and Google Cloud KMS holds the customer-managed encryption keys.

**6. A customer-managed key can be attached as a trial and detached later.** False. The attachment is permanent and disables some features, which is why you check what is turned off beforehand.